While automating a newsroom's chat setup, Ravi sends one request that prepares a channel for Claude and configures it too. An error comes back because a setting was refused, and he assumes nothing happened.

That assumption is wrong. With Claude Tag's Set Up Slack Channel endpoint in the Claude beta API, `POST /v1/organizations/claude_tag/slack_channels`, setup and configuration are two steps. `settings`, when included, is applied the way an update applies it. If that second step is refused, the response is the refusal, yet the channel remains set up with every setting unset. The error carries the channel's identifier in `details.slack_channel_id`.

Ravi takes the identifier from the error, corrects the refused value, and can apply the settings with the update call:

```
POST /v1/organizations/claude_tag/slack_channels/{id}
```